**Full-text search over Linear issues**

Looking up Linear issues by their text can be done with two fields of the Linear GraphQL API. The older one takes `query` together with `first` and `after`, and is called `issueSearch(query, first, after)`. The other takes `term`, the same two paging arguments, plus `filter` and `includeComments`. That field is `searchIssues`, which the linear-api skill in the claude-tag-plugins repository lists as the full-text search.

```graphql
searchIssues(term: "crash", first: 50) { totalCount }
```